Chloe wants one centrally administered HTTP tool server in all sessions, while teams keep the servers they already get from their repositories. Her first attempt was adding a top-level `mcpServers` block to `settings.json` on the runner host, which did nothing.

`settings.json` doesn't carry MCP server definitions, and the settings schema has no top-level `mcpServers` field. For runners in a Claude Code self-hosted environment (public beta, Team and Enterprise plans), the key that fits is `managedMcpServers`, placed in managed settings on the runner host. It requires Claude Code v2.1.259 or later.

The key provides HTTP and SSE servers without taking exclusive control, so servers from the other sources still load. That is why it suits Chloe better than the enterprise `managed-mcp.json` file, whose presence makes Claude Code skip the servers Anthropic's control plane delivers, including claude.ai connectors, apart from a few exceptions.